**PR Steward's Act on its own option**

**Act on its own** is one of the options under **PR Steward** in **Settings > Code** on claude.ai. When you select it, PR Steward, the Claude Code agent that addresses review feedback and attempts to fix failing checks and merge conflicts on GitHub, starts on each eligible pull request that you open. That includes pull requests in repositories that an Owner or Claude Ship admin set to **Manual**.